The sign-up step is often where potential new users of a product drop off, according to Anthropic. To make that step simpler for people who meet a plugin through Claude, Anthropic lets developers add Claude as a sign-in option from the plugin's MCP server. This option, announced as a beta on December 16, 2026, is called Sign in with Claude.